An HVAC installer wants one graphic showing three items he sells, side by side. He has named two of them and hasn't decided on the third.

Product grids and carousels have one image slot per product. The social-content-engine skill in Anthropic's small-business plugin tells Claude to enumerate those slots individually and map each to a specific product before generating the design. Its Shopify reference shows the mapping like this:

```
Slot Product1_Image → "18k BTU Mini-Split"  → asset_id confirmed
Slot Product2_Image → "Smart Thermostat"    → asset_id confirmed
Slot Product3_Image → —                     → MISSING, ask the owner
```

The `asset_id` is the ID returned when an image is uploaded to Canva, and it is the only value an autofill image field accepts. A slot with no product is marked as missing, and the installer is asked what belongs there.